**The Claude Console is showing my freshly created key right now. Safe to close this and grab it tomorrow when I start coding?**

Copy it before you close anything. The Claude Console shows the full value of a Developer API key only once, so tomorrow it won't be displayed again. The key is a secret that lets code call Claude through the Claude API, which means it needs a safe home: a secrets manager is a good example. Paste it there now and pull it out when you start coding.

If you do lose the key, the remedy is to create a new one with **Create key** on the API keys page, then copy and store that one when it appears.